All three client slots are taken on a Helm-deployed MCP tunnel in Claude Enterprise, and a certificate option change needs a second install to join. A fourth pod or host would put the installs over three tunnel clients, where one can be refused. Free up capacity by shrinking one existing install, and apply that change before the second install is added. The value to lower is that install's `gateway.replicaCount`.